A freight quoting tool logs every block that Claude returns. Reading the logs, its developer spots a pattern: Claude reasons, asks for carrier rates, receives them, and then writes the quote with no second round of reasoning. He suspects thinking was switched off halfway through.

Nothing is broken. In the Claude API, when thinking is combined with tool use, Claude responds with text only once tool results have been passed back. No additional thinking happens until the next `user` message, such as the shipper's follow-up question. The exception is interleaved thinking, which lets Claude think between tool calls, including after tool results arrive. If it is enabled, reasoning can follow the carrier rates. Interleaved thinking is automatic on requests that use adaptive thinking, while with manual extended thinking its support depends on the model. His logs fit a request without it.